Logging a dollar figure after each Claude API call takes a small helper in Python. It charges uncached input at the input price, 1-hour prompt cache writes at 2.0 times that price, 5-minute writes at 1.25 times, cache reads at the model's own cache-read price, and output at the output price. Because prices are quoted per million tokens, the sum is divided by `1_000_000`. The counts come from `response.usage` in the Anthropic Python SDK.

```python
def request_cost(response, input_price, cache_read_price, output_price):
    usage = response.usage
    cache_writes = usage.cache_creation
    w1h = cache_writes.ephemeral_1h_input_tokens if cache_writes else 0
    w5m = cache_writes.ephemeral_5m_input_tokens if cache_writes else 0
    total = (
        usage.input_tokens * input_price
        + w1h * input_price * 2.0
        + w5m * input_price * 1.25
        + (usage.cache_read_input_tokens or 0) * cache_read_price
        + usage.output_tokens * output_price
    )
    return total / 1_000_000
```

For Claude Opus 5.5 (`claude-opus-5-5`), pass `4.00`, `0.20` and `20.00`.